**Worked example: a pitch deck video with Screen Browser**

Suppose a founder has built a web app and wants a video of it for a pitch deck. The founder uses Screen Browser, a plugin from the Claude marketplace on claude.com that records videos of web apps with AI voiceover. The steps below follow the workflow that the plugin's listing describes.

1. **The request.** The founder asks the AI to "make a video of my app". The plugin includes a component named screenbrowser, and its description says to use it when someone asks for this. A video for a pitch deck is one of the kinds that the description names.

2. **The input.** According to the listing, the founder has two options. One is to give the AI the app's address. The other is to let the AI read the code.

3. **The script.** This part is the AI's job: it writes the script for the video.

4. **The recording.** Screen Browser records the video and hands it back.

A pitch deck video is only one of the cases covered. Had the founder wanted to introduce the app to new users, the screenbrowser description also lists onboarding videos, tutorials and walkthroughs. Demo, promo and launch videos are on the same list.